A developer of a fiction-writing app set up a URL to be told when Anthropic restricts or bans one of the app's user profiles. The server logs stay empty, and he starts checking firewall rules.

Silence is expected here. Organization webhooks, in beta on the Claude API, define two user profile events:

- `user_profile.enforcement_action_opened`
- `user_profile.enforcement_action_resolved`

Delivery of both isn't live, and Anthropic doesn't send them. An enforcement action, meaning a restriction or ban, therefore produces no call to his URL.

He can still prepare. Endpoints can be registered for these event types by listing them in `enabled_events`, and he can build a handler from the defined event format. To see open actions now, he can list user profiles with `enforcement_status[]=restricted` and `enforcement_status[]=banned`.